**I keep pasting documentation pages into my prompts and they come out full of menus and sidebar links. Is there a Claude plugin that cleans a web page up first?**

Page2AI, a plugin listed in the Claude marketplace, is built for this job. You give it the URL of a public web page, and it converts that page into clean Markdown meant to be used as context for a large language model. The conversion keeps the parts that carry structure: headings, code blocks along with their language hints, tables and tab panels. Navigation is dropped, so site menus don't end up in your prompt. The listing describes it as working on public page URLs.